**Q: If I only tell Claude which OpenSciEd lesson I'm teaching, without uploading or linking it, I believe the differentiation skill can still go find it. Am I right?**

You are, provided the Learning Commons Knowledge Graph connector is available. In the science sequence of Anthropic's `k12-lesson-differentiation` skill, Claude is told to call `find_curriculum_lessons` with `author="OpenSciEd"`. The call does two jobs. It retrieves context about the lesson, and when the teacher named the lesson rather than uploading or linking it (the skill calls this Scenario B3), it is how the lesson gets identified in the first place. Each call uses exactly one lookup mode: `ordinalName` for curriculum position, `lessonName` for title, or `caseIdentifierUUID` for the standard. The last mode doesn't apply to Scenario B3.